The `pause_turn` check in a Python client for the Claude API can be a short capped loop. `pause_turn` means that the server-side tool loop hit its iteration limit. Place the block right after every request, before other `stop_reason` checks. The cap of 5 prevents an infinite loop, and a turn still paused afterwards raises an error.

```python
for _ in range(5):
    if response.stop_reason != "pause_turn":
        break
    messages.append({"role": "assistant", "content": response.content})
    # once a response has a container, also pass container=<last container.id>
    response = client.messages.create(
        model="claude-opus-5-6", max_tokens=16000, messages=messages, tools=tools
    )
if response.stop_reason == "pause_turn":
    raise RuntimeError("giving up: turn still paused after 5 resumes")
```